Both `us-west3` and `us-east4` are bucket locations for Enterprise Frontier Safeguards (EFS), and they are easy to mix up. In this beta on Claude models on Google Cloud (Google managed), `us-west3` serves US multi-region endpoints, the `us` region, whereas `us-east4` serves Global endpoints, the `global` region. The third location, `europe-west4`, goes with EU multi-region endpoints, the `eu` region. A platform gives each region (a group of endpoints) that it uses a bucket of its own with a globally unique name. A wrong location or name can't be edited afterward.